Automatic scaling with demand and resilience through container orchestration are two results Anthropic associates with replacing legacy platforms. Teams get the first by turning scheduled processing scripts into serverless functions, and the second by moving on-premise systems onto Kubernetes clusters. Both moves illustrate how agentic coding solutions help teams reach modern, scalable architectures, a use case that the Code Modernization Playbook calls platform modernization.